Release, waiver, assumption of risk and comparative fault are affirmative defenses, and an event supporting one earns a 🔴 tag on a defense-side litigation timeline. So does an event that opens a statute-of-limitations or jurisdictional defense, or one that breaks a claim element through failure of causation, notice or reliance. Events that undermine the plaintiff's narrative are marked 🟡, with ⚪ left for background. These assignments make up the defense framing in the chronology skill of litigation-legal, a plugin in Anthropic's anthropics/claude-for-legal GitHub repository.